**My Managed Agents chat app needs a Stop button. Is there a cancel endpoint that kills the agent instantly?**

Stopping goes through the same channel as any other event you send. In Claude Managed Agents, you send a `user.interrupt` event to the session. With the TypeScript SDK, the button's handler looks like this:

```ts
async function onStopClicked() {
  await client.beta.sessions.events.send(session.id, {
    events: [{ type: 'user.interrupt' }],
  })
}
```

The halt isn't instant. The session carries on until it reaches a safe boundary and only then goes idle, so show a "stopping" state after the click. One exception applies: an interrupt sent while the session is paused at its budget is accepted and ignored, and it never shows up on the stream.